**When `guardrail.trace` events are written**

A `guardrail.trace` event is an audit log entry that the Claude apps gateway writes for an Amazon Bedrock upstream with `guardrail_trace: true` (Claude Code v2.1.314 or later on the gateway server). It appears when a guardrail filter fired or when the guardrail's action is `INTERVENED`. Search by `email` or `sub` to find a given developer's events. A single streamed request can produce several events, and one of them can have an empty `filters` list, so read all events that share the same `request_id`.